Sales reps at a solar installer spend evenings building proposals: a workbook in which panel counts, production estimates and payback figures sit on separate tabs tied together by formulas, plus slides for the homeowner meeting. The company wants its internal tool to draft both, in its own house style.

Claude Opus 5 fits these office and document tasks. It generates and works with complex, multisheet spreadsheets containing non-trivial formulas, and it produces well-structured slide decks. Any specific style or template it needs to follow belongs in the prompt, so the developer should spell out the house rules:

```text
Workbook tabs, in order: Inputs, Production, Payback. Use formulas, not typed totals.
Slides: follow the five-slide template described below, one headline per slide.
```

Because Claude Opus 5 also works with existing spreadsheets, a rep's earlier workbook can serve as the starting material.